The valuation support pack, as described in Anthropic's guide "The AI investment firm", is material that agents assemble for a fund's private holdings. It includes comparables and a memo, and it is prepared for the valuation committee. The guide places this task within its use case on checking the fund administrator's net asset value (NAV), part of back-office fund finance.